Token counts that rise by roughly 30% for unchanged text are expected after moving from Claude Sonnet 4.6 to Claude Sonnet 5 on the Claude API, and the cause is the newer model's tokenizer. Estimates measured on Claude Sonnet 4.6 therefore run low. Those counts are measured against Claude Sonnet 5's limits of 1M context tokens and 128K output tokens. For image input, the model has high-resolution vision at 2576px.